# Review of a draft GitLab rollout for Claude Tag

An admin circulated this plan for connecting GitLab to Claude Tag, and a colleague reviewed it.

```text
Goal:    Claude reads code and browses issues and merge requests
         for one channel
Role:    highest GitLab role available, "to be safe"
Token:   no expiry chosen; copy it from GitLab again when needed
Connect: first GitLab token, added from the Claude's connectors tab
```

**On the role.** The role held by Claude's GitLab account determines which API calls succeed, and the lowest role that covers the work is the one to grant. Your goal is reading code and browsing issues and merge requests. That needs less than creating issues, posting review comments, or acting on pipelines, so the highest role is more than this job requires.

**On the token.** Copying it again later will not work, because GitLab reveals a personal access token only when it is created. Store it somewhere retrievable at that moment. Also give it an expiry in line with our rotation policy.

**On where it is connected.** As the first token added from the **Claude's connectors** tab, it would be on in every workspace and channel as soon as you save. Since you want a single channel, connect GitLab from that channel's page instead, which is also possible from a single workspace's page. If more channels join later and a bundle covers them, add GitLab from the bundle's page under **What's in it**, which limits it to the bundle's channels. A third option is to restrict the connector to some channels on GitLab's page.